# Worked example: Part 1 of Ship Your First Managed Agent

Part 1 of Anthropic's Ship Your First Managed Agent workshop brings a single agent online in a mock on-call dashboard, using Claude Managed Agents.

**Step 1: give the prompt.** The participant types this into Claude Code, in their own words if they prefer:

```
get the agent online
```

**Step 2: let Claude Code write the app.** It fills in eight functions:

1. an environment
2. the uploaded log
3. a skill
4. the agent
5. a session
6. the event stream loop
7. the custom tool handlers
8. session delete

**Step 3: wait for the check.** The script `check.py` exercises the real agent against the live API, which is why a check takes between one and three minutes. Questions to the agent take the same time.

**Step 4: ask a question.** After the check passes, the participant reloads the dashboard, clicks **+** for a new session and asks, "What caused the checkout latency spike?"

**Step 5: read the tool calls.** Each call carries a label showing where it ran. A `sandbox` call executes in the agent's cloud container. A `local` call executes on the participant's own laptop, inside the `handle_tool()` function.

**Optional step: change the agent.** A second prompt to Claude Code alters how the agent, called the commander, finishes its replies:

```
make the commander end every answer with a one-line status for an exec
```

The participant then starts a new session and repeats the question to see the effect. The agent ID does not change; the edit publishes version 2 of the same agent.